How long a wait feels to the user of a Claude-powered app depends partly on what the interface shows during it. Streaming the output lets text appear while the model is still producing it, and loading states signal that work is underway. Both minimize perceived wait time. The Claude Cookbook's "Latency Optimization on the Claude API" notebook counts these interface choices as a latency lever of their own, under the name user experience design.